**Q: Opus costs more per token than Sonnet, so Sonnet is always the cheaper choice, right?**

Not always. Tokens are the small units of text Claude processes, and a more capable Claude model generally does cost more for each one. The number that matters more, though, is the cost per task. A more capable model often finishes a difficult task in fewer turns, so on long or hard work it can cost less overall despite the higher per-token cost. That is one reason Anthropic recommends starting on Opus. To see how it plays out for you, run the same job on both models and count the follow-up turns and retries each one needs.